**`POST /api/v1/slo` and SLO definitions (Datadog API)**

`POST /api/v1/slo` creates a Datadog SLO (service level objective), while `PUT/DELETE /api/v1/slo/{id}` updates or deletes an existing one. The datadog-api skill in Anthropic's claude-tag-plugins repository lists three values for an SLO's `type`: `metric`, `monitor` and `time_slice`. Thresholds are an array of objects, each holding a timeframe, a target and a warning level, as in this example:

```json
[{"timeframe":"30d","target":99.9,"warning":99.95}]
```